**We sometimes have Slack guests in our channels. Where in Anthropic's Terraform provider can I see how Claude is configured for that situation?**

Look at `settings.guest_policy` in the `anthropic_beta_claude_tag_slack_workspace` data source. It is a read-only attribute that describes what Claude does in a channel while a Slack guest is in it. It has three nested attributes: `allow`, `channel_only` and `restrict`. The nearest settings level that sets the guest policy decides it. Without `include_inherited`, you see what the workspace itself stores; with `include_inherited = true`, you see what applies once the organization's Slack defaults are taken into account.